**A reviewer opened a flagged conversation and there's no thinking, and the attached image is a stub. Is the file truncated?**

Probably not, because a Transcript in Enterprise Frontier Safeguards (beta) isn't an exact copy of the message. Anthropic removes thinking blocks and redacts MCP server tokens, and an image or a document can appear as a placeholder.

A Transcript is a JSON object for one message in a Safety Case, and the Safety Case file gives its location in `object_key`. It holds the `request` and `response` in the Messages API's format. The `request` includes the `metadata` parameter that you sent, which is where `user_id` lives. The `response` can be `null`, so your review tool shouldn't assume it's there.